Copy.ai uses Claude for long-form content generation, one of the example uses listed in Anthropic's case study of the go-to-market AI platform. In this role, Claude powers the creation of blog posts, articles and thought leadership pieces. The starting material is an interview transcript or a brief outline. The case study described Copy.ai as using the Claude 3 model family across most of its generative AI products.